Cloud consolidation is on the agenda at a dental practice software company, which has a signed healthcare agreement with Anthropic. An architect proposes reaching Claude through Amazon or Google and expects staff prompts to get Anthropic's added safeguards there.

The plan runs into a limit of Enterprise Frontier Safeguards (EFS), which is in beta. The agreement is a Business Associate Agreement (BAA), and with a BAA, EFS is not currently available on Amazon Bedrock. The same holds for Claude Models on Google Cloud (Google managed), so picking one cloud over the other changes nothing.

Claude Platform has its own condition to weigh: accepting the terms there gives access to EFS only to organizations that don't process protected health information (PHI), with or without a BAA. If the company also has Legacy Zero Data Retention (ZDR), it should use EFS in a new organization.